Before launch, a developer building a travel-planning assistant wants a spreadsheet that predicts the monthly bill. The assistant calls an in-house hotel lookup function and also searches the web, and her first draft only counts the words that travelers type and read.

Tool use on the Claude API, where Claude calls functions that the developer defines or that Anthropic provides, is priced on three components, so the spreadsheet needs three lines:

1. All input tokens sent to the model, including those in the `tools` parameter, where her hotel lookup is defined.
2. The output tokens that Claude generates.
3. Additional usage-based pricing for server-side tools, meaning tools that Anthropic runs on its own infrastructure.

The third line applies to her web search calls, which are charged per search performed. Her hotel lookup runs in her own application and contributes only to the token lines.